Searching the logs turned up nothing, yet the on-call developer for a sports-statistics agent isn't convinced that a deleted session released its disk. The cluster is Amazon EKS.

In self-hosted Claude Managed Agents, the dispatcher logs lines about sessions that look deleted but still hold a volume, and it writes them every 5 minutes. An empty search therefore calls for a retry 5 minutes later. If the session is still absent, ask Kubernetes directly. On Google Kubernetes Engine (GKE), the command is:

```bash
kubectl -n cma get sandboxes -l anthropic.com/session-id=<session-id>
```

On EKS and every other non-GKE cluster, swap the resource name, here and in the other volume cleanup commands:

```bash
kubectl -n cma get sandboxclaims -l anthropic.com/session-id=<session-id>
```

No output means the volume is gone. A listed object means cleanup continues, and the next step is confirming that the session really is deleted before removing anything.